**If I install many Agent Skills, is all their content loaded up front?**

*Worried about token use. Many Skills, some with several reference files. Does Claude read everything at startup?*

It doesn't. Loading happens in three stages:

1. At startup, only metadata is pre-loaded, which is the name and description of every Skill.
2. When a particular Skill becomes relevant, Claude reads its `SKILL.md`, the Skill's main instruction file.
3. Any additional files in the Skill are read only as needed.

So not every token you write in an Agent Skill has an immediate cost. A Skill that never becomes relevant contributes just its name and description to the context window, and its reference files stay unread until Claude needs them.